An accountant asked Claude for a flyer advertising tax-season appointments, using the Moda plugin. The headline has one wrong word, and his partner thinks the whole layout should feel calmer. He has never used design software and is unsure who makes which change. With Moda, both routes are open: a user can edit any element directly or ask Claude to revise the whole design. He can fix the single word himself and hand the broader rework to Claude. Moda's listing in the Claude marketplace says, "Every layer stays under your control, like Figma or Canva," comparing the plugin with those two design tools. The listing also states, "No design skills needed."